Oleg, a sales analyst, suspects that he gets a lesser Claude in direct messages, because a task that went smoothly in the sales channel did not work the same way in his DM.

In Claude Tag, Claude can do the basics in any space, whether a channel or a DM. Three things differ by place. The first is who else is in the work: a public channel lets colleagues join in, while a DM involves only Oleg. The second is which tools Claude can use, since the tools connected to a channel serve the people in it. The third is where Claude keeps what it learns: corrections saved in a public channel go to the channel's notes, while those saved in a DM stay with him.

To see what applies in either place, Oleg can ask Claude there: "what can you access from here?"